**Slash command arguments that never get filled in**

A Claude Code slash command receives its arguments through placeholders such as `$1`, `$2` and `$ARGUMENTS`. When they are not replaced, search the command file with `grep '\$1'` and `grep '\$ARGUMENTS'` to verify the syntax. A one-line command helps as a first test:

```bash
echo "Test: \$1 and \$2" > .claude/commands/test-args.md
```

Both suggestions come from the debugging advice in the plugin-dev plugin's command-development testing guide, hosted on GitHub in anthropics/claude-plugins-official.